`"omitted"`, the default value of `thinking.display` on Claude Fable 5.2, leaves the text of every `thinking` block empty. That includes the progress-update `thinking` blocks the model writes between tool calls. It is therefore the wrong setting for a harness that counts silent tool-calling steps, meaning steps with no `text` block and no `thinking` block with text, before sending a reminder. The count needs `display` set to `"updates"` (beta, `thinking-display-updates-2026-08-18` header) or to `"summarized"`.